**If I attach my KMS key to a workspace that's been in use for months, all its old data moves under my key, doesn't it?**

It doesn't. With customer-managed encryption keys (CMEK) on Claude Platform on AWS, existing data stays under Anthropic's key after you attach yours. That is why a new workspace is the ideal target.

A new workspace is recommended, not required, so an older one is still eligible if it meets two conditions. It must have no key attached yet, and it can't be the Default Workspace. If your months-old workspace passes both checks you can attach the AWS KMS key to it, keeping in mind that the data it already holds remains under Anthropic's key.